`organization_id` is the Compliance API parameter that selects which child organization's Access Transparency transparency log a parent-organization key reads. The transparency log is a beta feature: an append-only, signed record of Access Transparency events that Anthropic maintains for eligible customers with Access Transparency enabled. A parent key that passes `organization_id` can read the log of any enrolled child, so that single credential covers verification of all of them. A generic tlog-tiles client needs a thin wrapper to send this parameter together with the `x-api-key` and `anthropic-version` headers.